Where does the key go? A developer building a menu-planning agent for a school catering company holds one permanent key for the firm's model relay and is tempted to type it into the settings file.

With `inference.provider: gateway` on a self-hosted Claude Managed Agents server, the settings name an environment variable and never hold the key's value. The key lives in that variable:

```yaml
inference:
  credentials:
    supplier: env
    env: { var: LLM_GATEWAY_KEY }
    send_as: { header: x-api-key }
```

`env` points at the variable, here `LLM_GATEWAY_KEY`. `send_as` names the header that carries the key to the gateway, here `x-api-key`. If the relay expects a bearer token instead, the developer leaves `send_as` out and the server sends `Authorization: Bearer <key>`. This block suits a gateway that takes one long-lived key. Short-lived tokens use a different `credentials` block.